To wipe all of an end user's stored secrets in Claude Managed Agents (beta) while keeping a record that the credentials existed, archive the user's vault, which is the container holding those credentials. There is no need to handle the credentials one at a time, because the operation reaches all of them: secret values are purged, and the records stay available for audits. The endpoint takes the vault's ID in the path:

```
POST /v1/vaults/{id}/archive
```